Before approving automated pull request reviews for a robotics startup, finance manager Olu needs a rough number for the budget. The engineers' changes range from small fixes to large rewrites, so he doubts that a single flat price applies.

He's right. Code Review for Claude Code, the service that analyzes GitHub pull requests and posts inline findings, is billed based on token usage. Each review averages $15–25. The cost scales with three things: the size of the PR, the complexity of the codebase, and how many issues require verification. Verification is the step that checks results against actual code behavior to filter out false positives.

Olu can use that average per review as a planning figure. The usage is billed separately through usage credits. Code Review is available on Team and Enterprise plans, but not with zero data retention enabled.